# Troubleshooting: Claude Code native install on Windows

Windows has two native install commands for the Claude Code CLI, one for each shell. Read your prompt before choosing: `PS C:\` means PowerShell, and `C:\` with no `PS` means CMD.

PowerShell:

```powershell
irm https://claude.ai/install.ps1 | iex
```

CMD:

```batch
curl -fsSL https://claude.ai/install.cmd -o install.cmd && install.cmd && del install.cmd
```

**Symptom: `The token '&&' is not a valid statement separator`.** The CMD command was entered in PowerShell. Use the `irm` command instead.

**Symptom: `'irm' is not recognized as an internal or external command`.** This is the opposite mix-up: the PowerShell command was entered in CMD. Use the `curl` command instead.

**Symptom: nothing appears on screen after starting the install.** The install command gives no progress output while it downloads Claude Code. Let it finish, open a new terminal window and run `claude --version`. If the installation works, you see a version number and then `(Claude Code)`.

**Symptom: `claude` is reported as `not recognized` (or `command not found`).** Verify your PATH, the list of directories that the shell searches for commands.

**Symptom: Claude Code uses PowerShell as its shell tool rather than Bash.** That is the fallback on native Windows when Git for Windows is not installed. Git for Windows, available at https://git-scm.com/downloads/win, is recommended there because it lets Claude Code use the Bash tool. A setup under WSL (Windows Subsystem for Linux) does not need Git for Windows.